**Q: I pointed my Claude Code self-hosted runner at our Agent Proxy. Where can I see that it's actually polling through it?**

From your own shell, look at `last_poll_at` in the runner's `/healthz` response and check that it shows a time. For a runner that started with direct API access closed, a time there shows that it polls through the self-hosted Agent Proxy (public beta).

Two conditions matter. This confirmation is for runners that register through the proxy, so it doesn't apply to a runner that registers directly. An on-demand runner must be checked while its session is running.

The check also has a token part: in a session with no repository, `claude self-hosted-runner decode-token` should answer `this is a proxy session token`.